**Confirming that managed permission rules took effect**

After an Owner saves permission rules, such as a deny list, in Claude Code's server-managed settings (the configuration set centrally on claude.ai for Team and Enterprise organizations), the next question is whether those rules are live for developers. The test takes two steps on a user's machine: close and restart Claude Code, then look at the permission rules in effect for that user. The command that displays those effective rules is `/permissions`.